A record label tags its back catalog with an agent tuned on Claude Opus 4.7. Long albums send it down lookup chains, and the developer wants it to wrap up neatly as its token allowance shrinks. Meanwhile, the label is consolidating on Microsoft Foundry (hosted on Azure).

Task budgets provide that countdown: an advisory token total for the full agentic loop, in beta on the Messages API, set in `output_config.task_budget` with the header `task-budgets-2026-03-13`. Claude Opus 4.7 qualifies, as the lowest-numbered Opus model listed. It appears on the Claude API, Claude Platform on AWS, both Claude Models on Google Cloud offerings and Microsoft Foundry (hosted on Anthropic), but not on Foundry hosted on Azure.

To keep the feature after the move, the developer can switch to Claude Opus 4.8, Claude Opus 5 or Claude Opus 5.5. Those three are listed on every supported platform, Azure-hosted Foundry included.